**claude-automation-recommender: beyond the reference lists**

`claude-automation-recommender`, the skill in Anthropic's claude-code-setup plugin, comes with reference files of common patterns, such as `references/mcp-servers.md` and `references/skills-reference.md`. Its guidelines tell Claude not to stop there: Claude should use web search to find recommendations specific to the codebase's tools, frameworks and libraries. The skill also directs Claude to end by noting that users can request more recommendations for any specific category.